**Q: I'm new to this. A colleague said the LinkSquares plugin for Claude has tools for contract templates as well as for agreements. Did she have that right?**

She did. The LinkSquares tool list on the Claude marketplace has two tools named for agreements, `create_agreement` and `download_agreement`, and two named for contract templates, `list_contract_templates` and `start_contract_template`. It also includes a tool called `update_form_field`. Those five are among the plugin's 14 tools. Creating agreements is one of the activities that the listing highlights, together with managing legal requests and searching contract data directly from Claude.